**Why Claude produced a download instead of a Google file**

A prompt that asks only for a "doc" or a "deck" gets a local, downloadable file from Claude. The wording decides the outcome. To land in Google instead, the request must name the format (a Google doc, a Google sheet, or a Google Slides deck) or include a link to a Google file that already exists. Claude then uses its Google Docs, Sheets, or Slides connector, prompting the user to connect it if it is off.